**What do the `svac_`, `fdis_`, and `fdrl_` ID prefixes mean in the Claude Admin API?**

*I'm new to workload identity on Claude Platform and can't tell these three objects apart.*

They are the three Workload Identity Federation (WIF) resources that the Admin API manages:

- **Service accounts (`svac_...`)** are non-human identities. Service account keys and WIF tokens both act as a service account.
- **Federation issuers (`fdis_...`)** are the OIDC identity providers you register. Their tokens may assert workload identity for your organization.
- **Federation rules (`fdrl_...`)** map an issuer's tokens to service accounts and scopes.

Put together, the issuer is the provider whose tokens count, and the rule says which service account and scopes those tokens map to. Managing any of the three through the Admin API takes an access token with the `org:admin` scope.